"Always start with the default model and effort level" is a Claude Enterprise setting that opens every new conversation on the organization's default model and default effort level instead of the model the user last used. To enable it, an admin goes to Default model in Organization settings > Models, selects "Choose a specific model," picks a model, turns on the switch, and clicks "Save." It isn't available with Anthropic's recommended default.